With `max_retries`, an Anthropic SDK client controls how many times it repeats a failed Claude API request. The SDKs already retry 429 rate-limit errors and 5xx server errors with exponential backoff, and the default setting is:

```
max_retries=2
```

A developer who needs different retry behavior changes this value. One kind of 429 does not clear through retrying: when an organization reaches its usage tier's monthly spend cap, the response has no `retry-after` header, and retries keep failing until access resumes.